An observability engineer named Dana wants to see exactly what Cowork sends to the model and what comes back, so she can trace a long task step by step in her log viewer.

The **Full model API traffic** checkbox under **Content capture** in Cowork monitoring (Team and Enterprise plans, in **Organization settings > Data and privacy**, where the checkboxes are available) adds the request and response bodies of calls to the model. Its matching category in the per-device `otlpContentCapture` key is `rawApiBodies`. Those bodies include prompts, responses, tool inputs, and tool results, whichever other checkboxes she selects, so clearing **User prompts** doesn't keep prompt text out of them.

Coverage depends on where a session runs. Cowork sessions on the user's computer carry this content. Only some cloud sessions do, so Dana shouldn't count on it being present or absent there. Chats don't carry it.